Before the morning meeting, a plant manager scans the downtime figures and asks how he can be sure that yesterday's breakdown, recorded by both the floor system and the diagnosis, was not added in twice.

The `breakdown-to-next-report` skill in Anthropic's Claude for Manufacturing plugin requires two lines in its output that answer this:

- "Matched the diagnosis record to MES row <asset, started_at> on asset plus start time"
- "counted once."

MES is the manufacturing execution system, whose downtime row describes the same stoppage as the diagnosis record. The first line states the match rule and identifies the row; the second confirms that the stoppage was counted a single time. The skill's reason is that flagging a possible double count without stating the rule leaves the reader to reconcile it. Where no MES row matches, the output says that instead.